**Q: Does anyone really have one AI review another AI's answer, or is that only a theoretical idea?**

People do it. In Anthropic's Education Report "How people check Claude's work," based on interviews with 129 Claude Academy participants, 10 accounts described using a second AI to check the first AI's work on nuanced knowledge work tasks.

The report counts another AI as one kind of external check on Claude's output, alongside source documents, official docs, a person's own data, and another person. The number is a count of accounts within this sample, where most respondents had used Claude daily for six months or longer, and the report makes no claims about how prevalent the practice is among other users.